**I assumed the `version` field in a Claude Managed Agents update picks which version of the agent I'm editing. Is that right?**

That isn't its job, since past versions can't be edited. On `POST /v1/agents/{id}`, `version` is an optional field for optimistic concurrency: you state the version you believe is current, and the API rejects the update with a 409 if the agent's current version is different.

```http
POST /v1/agents/agent_abc123

{"version": 3, "description": "Answers billing questions"}
```

Leave `version` out and the update is applied unconditionally, with no such check. Supplying it is the recommended default. Omitting it suits a sync loop that owns the agent, with the caveat that the most recent update silently replaces any concurrent one.